Listing an account's meeting or webinar summaries in Zoom takes more than the basic summary read scope. Of the two classic OAuth read scopes for summaries, only `meeting_summary:read:admin` ("View all user meeting summaries") is associated with List an account's meeting or webinar summaries. Fetching an individual summary with Get a meeting or webinar summary is covered by that admin scope and also by `meeting_summary:read` ("View your meeting summaries"), which covers nothing else. The Zoom plugin for Claude records this split in its classic scopes reference.